**What is Claude for Financial Services actually meant to do?**

I keep seeing the name and can't tell whether it's a trading tool or something else. What kind of work is it for?

**Answer:** Claude for Financial Services is AI assistance for the research, analysis and documentation work that financial professionals do. In practice, people use it to help finish research tasks, build financial models and write investment documentation. The best fit is someone who has to get through a large volume of financial information and turn it into an analytical output. If your week involves reading a stack of filings and producing a model or a memo from them, that is the pattern it serves.